**Textbook passage: the shape of Claude's feature set on `bedrock-runtime`**

Amazon Bedrock's `bedrock-runtime` endpoint exposes Claude through two AWS APIs, `InvokeModel` and `Converse`. Its feature set differs from that of the Claude API, and the differences are easiest to remember in three groups.

The first group holds what is available. The Messages API works on this endpoint, and so do thinking, citations and structured outputs. Tool use is supported, and four named tools come with it: the Bash tool, the Computer use tool, the Memory tool and the Text editor tool.

The second group holds the tools and agent infrastructure that are missing. Four server-side tools are not supported: code execution, web search, web fetch and advisor. Three pieces of agent infrastructure are absent as well, namely Agent Skills, the MCP connector and programmatic tool calling. Note how close the names can be. Tool use is supported while programmatic tool calling is not, and the Bash tool is supported while code execution is not.

The third group holds whole products and API endpoints. Claude Managed Agents is not offered on `bedrock-runtime`. Five API endpoints are also unavailable: Message Batches, Models, Admin, Compliance, and Usage and Cost.

These lists are highlights, so some features appear in none of the groups. For such a feature, the procedure has two steps. Find the feature in the Claude Platform Features overview, then open its page and read the part headed Availability. The entry that applies to `InvokeModel` and `Converse` is labeled Amazon Bedrock (`bedrock-runtime`). Bedrock also has a separate `bedrock-mantle` endpoint, so match the endpoint name in the label before relying on an entry.